Derek is retired, his kitchen tap has been dripping for a week, and he has no wish to create yet another username and password just to find someone to fix it. He also doesn't know the technical name for the faulty part. Neither point blocks him from using the Checkatrade plugin for Claude, which finds local tradespeople in the UK.

The Checkatrade plugin needs no account, sign-up or login. It requires two things: a valid UK postcode and a description of what needs doing, written in plain English. Derek can type his postcode and say that the kitchen tap keeps dripping, and Claude returns ranked local results that he can compare. The postcode has to be a valid UK one.